**Do all Claude models split text into tokens the same way? I'm sizing a 35,000-character English document.**

They don't. Claude 4.7 and later models, along with Claude Mythos Preview, use a newer tokenizer (the method that encodes text into tokens). For identical text it yields approximately 30 percent more tokens than earlier Claude models do. On those earlier models, one token represents approximately 3.5 English characters.

By that arithmetic, your 35,000 characters come to roughly 10,000 tokens on an earlier model and roughly 13,000 on Claude 4.7 and later or Claude Mythos Preview. Both numbers are only estimates. Token counting with the model you intend to use gives the exact count.